By default, a bare `io.Reader` uploaded to the Claude API through the Anthropic Go SDK travels as a multipart form part with no file name and the generic type `application/octet-stream`. A name appears only if the reader offers `Filename()` or `Name()`, and a different type appears only if it offers `ContentType()`. To specify both values without relying on those methods, wrap the reader in `anthropic.File()`, passing reader, file name and content type in that sequence:

```go
fileMetadata, err := client.Files.Upload(context.TODO(), anthropic.FileUploadParams{
	File: anthropic.File(file, "custom-name.json", "application/json"),
})
```